After several acquisitions, a ticketing marketplace for live concerts runs Go, Java, C#, Rust, PHP and Ruby side by side. Each team has been asked to call Claude through AWS using signed requests, and the shared chat keeps filling with the same question: what do I import?

For Claude in Amazon Bedrock on the `bedrock-mantle` endpoint, signing with SigV4 (AWS request signing) needs the Bedrock Mantle entry point of the Anthropic SDK, and its name changes with the language:

| Language | Entry point that signs with SigV4 |
| --- | --- |
| Go | `bedrock.NewMantleClient()` |
| Java | `BedrockMantleBackend` |
| C# | `AnthropicBedrockMantleClient` |
| Rust | `bedrock_mantle::Client` |
| PHP | `MantleClient` |
| Ruby | `Anthropic::BedrockMantleClient` |

Java differs slightly: `BedrockMantleBackend` is handed to `.backend(...)` on `AnthropicOkHttpClient.builder()`. A team that keeps the standard client with a changed base URL is limited to bearer tokens.